**Which Zoom Video SDK Windows sample to study first, and what follows**

Someone new to the Zoom Video SDK on Windows is advised to learn to join a session before handling media. The minimal join is shown in VSDK_SkeletonDemo. Capturing comes next: video with VSDK_getRawVideo, then audio with VSDK_getRawAudio. Sending custom media into a session comes last, first video through VSDK_sendRawVideo and finally audio through VSDK_sendRawAudio. This five-step order is the recommended learning path given by the samples guide in the Zoom plugin for Claude, in Anthropic's knowledge-work-plugins repository.